Rosa drives a delivery van and has been named in a civil lawsuit. She cannot pay for a lawyer, so she plans to appear in court on her own behalf. She already uses Claude and wonders whether something made for people in her position can be added to it.

Courtroom5 is one such option. It is listed as a plugin in the Claude marketplace on claude.com, at claude.com/marketplace/plugins/courtroom5, with the description "Civil legal guidance for self-represented litigants." A self-represented litigant is a party to a case who appears without an attorney, which describes Rosa. The listing page has an "Add to Claude" link that opens in a new tab. Courtroom5 brings three tools: `case_intake_assessment`, `deadline_calculator` and `next_step_guidance`.